The thread that handles button presses on a museum's audio-guide server must stay free, yet visitors expect Claude's description of a painting to appear bit by bit. The developer's first idea is to start a new thread by hand for every request.

The Anthropic Java SDK already covers this through asynchronous streaming. When `createStreaming` is called on an asynchronous client, it returns an `AsyncStreamResponse` (`com.anthropic.core.http.AsyncStreamResponse`). The code consumes its chunks, the pieces of the response, by passing a callback to `subscribe()`:

```java
MessageCreateParams params = MessageCreateParams.builder()
    .maxTokens(1024L)
    .addUserMessage("Describe The Night Watch for a museum visitor.")
    .model(Model.CLAUDE_OPUS_5_6)
    .build();

client.async().messages().createStreaming(params).subscribe(chunk -> IO.println(chunk));
```

Calling `async()` switches a synchronous `AnthropicClient` to asynchronous execution. By default, the stream runs on a dedicated cached thread pool that belongs to the client, so the current thread is not blocked. Before JDK 25, use `System.out.println` in place of `IO.println`.